The `output-300k-2026-03-24` beta header, used for extended batch output, doesn't lift the output limit of Claude Sonnet 5.6. Batch requests for this model should set `max_tokens` to 128,000 or lower, with longer output divided among several requests. An oversized value doesn't block batch creation: the API creates the batch, and then each request above the limit ends with an `errored` result.